**Claude pushed a commit but CI never started: check the token**

When Claude's commits appear on a branch and no CI workflow runs, look at which token made them. Commits created with GitHub's default token don't set off other workflows. In the Claude Code GitHub Action, the culprit is passing `github_token: ${{ secrets.GITHUB_TOKEN }}`. Either supply a custom app token in its place or leave the input out so the Claude GitHub App identity is used:

```yaml
- uses: anthropics/claude-code-action@v1
  with:
    anthropic_api_key: ${{ secrets.ANTHROPIC_API_KEY }}
```